Phase 1 of the deck-refresh skill, from the pitch-agent plugin in anthropics/financial-services, tells Claude to use `ask_user_question` to learn how the new numbers are arriving. A pasted old-to-new mapping is the clearest case. An uploaded Excel file requires Claude to confirm which column is which before trusting it. If the user supplies only the new values, Claude works out what each one replaces and confirms that mapping before touching anything, since a figure assigned to revenue that was meant for gross profit is what the skill calls "a quiet disaster".